**The `skills` array and repository skills**

The `skills` array on an agent definition is one of two ways that skills (reusable, filesystem-based expertise) reach an agent in Claude Managed Agents (beta). The other is loading them from a GitHub repository mounted on the session. This Python example attaches a skill through the array:

```python
agent = client.beta.agents.create(
    name="Financial Agent",
    model="claude-opus-5-6",
    system="You are a financial analysis agent.",
    skills=[
        {"type": "anthropic", "skill_id": "xlsx"},
    ]
)
```